# Decision guide: fixing `Google Cloud credentials expired or invalid` in Claude Code

Claude Code shows `Google Cloud credentials expired or invalid` when a request to Google Cloud's Agent Platform returns a 401. Agent Platform uses that status for credential expiry, so the message means your Google Cloud credentials expired or were rejected. The right fix depends on how Claude Code authenticates in your setup. Work through these questions in order.

**Does the hint in the message say credentials are managed by this environment?**
Then the credential belongs to the app that launched Claude Code, and the remaining branches don't apply to you. Retry, or contact your administrator.

**Did you set `CLAUDE_CODE_USE_ANTHROPIC_GOOGLE_CLOUD`?**
Use the troubleshooting steps for Claude Models on Google Cloud (Anthropic managed) in place of the Agent Platform steps below.

**Do you sign in with application default credentials?**
Run the `gcpAuthRefresh` command, a configured refresh command that the message names, or run this one:

```bash
gcloud auth application-default login
```

Complete the sign-in and retry.

**Do your requests pass through an LLM gateway with `CLAUDE_CODE_SKIP_VERTEX_AUTH` set?**
The credential to renew is the gateway token. Refresh it in `ANTHROPIC_AUTH_TOKEN` or `ANTHROPIC_CUSTOM_HEADERS`, then retry.

**Do you authenticate with a service account key file?**
Check that `GOOGLE_APPLICATION_CREDENTIALS` points at a valid key.